Part 4 of "Ship Your First Managed Agent", an Anthropic workshop in the anthropics/cwc-workshops GitHub repository, covers file output and is planned for about 10 minutes. The participant begins it by typing one prompt into Claude Code:

```
let it write a postmortem PDF
```

Claude Code responds by attaching a second skill, `postmortem-report`, to the agent and implementing the download. The participant then asks the agent "Write the postmortem PDF." and a download button appears under the chat in the on-call dashboard.